**Aren't Amazon Bedrock and Claude Platform on AWS interchangeable for tracing?**

*We trace Messages API calls on Bedrock with the Anthropic SDK's OpenTelemetry support, and I was going to add Managed Agents on the assumption that all AWS routes behave alike.*

They aren't interchangeable here. Claude Platform on AWS supports OpenTelemetry tracing in the Anthropic SDK for both the Messages API and Managed Agents, on all models. Amazon Bedrock and Amazon Bedrock (bedrock-runtime) list SDK tracing for the Messages API only, also on all models. Your current Messages API spans are therefore supported on any of the three AWS offerings. For Managed Agents spans, meaning the requests that your code sends and, in the Python, TypeScript, and Go SDKs, the tools that the session tool runner runs, Claude Platform on AWS is the AWS offering that lists support.